**Q: I'm putting together a short intro for my analytics team and I'm pretty new to this myself. What would people actually use the Informatica plugin for Claude for, day to day?**

The plugin's listing in the Claude marketplace names four uses, and they make a workable outline for your intro. The first is finding governed data, such as certified tables on a topic and their owners. Second comes checking sensitivity before querying, for instance whether a column is classified as sensitive. The third is looking up glossary terms, meaning the definitions in the business glossary. The last is getting safe-usage guidance, such as which certified datasets suit a report. All four draw on the enterprise catalog in Informatica Intelligent Data Management Cloud (IDMC), and your team will need an IDMC tenant plus the Informatica Catalog Discovery connector.